**Holding the next line of Java until an async Claude stream ends**

Because asynchronous streams in the Anthropic Java SDK do not block the current thread, a statement that depends on the finished stream needs an explicit wait. A future for the end of the stream provides it: call `.join()` on that future. If waiting is unwanted, attach `.whenComplete((unused, error) -> ...)` to the same future and test whether `error` is null (success) or not (failure). The future is obtained by calling `onCompleteFuture()` right after `subscribe()`.

```java
client.async().messages().createStreaming(params) // params: MessageCreateParams
    .subscribe(chunk -> IO.println(chunk))
    .onCompleteFuture()
    .join();
```